# How to check an executor and advisor pair in Python before sending a request

The Claude advisor tool (beta, header `advisor-tool-2026-03-01`) lets the model that does the task, the executor, consult a second model, the advisor, mid-generation. On the Messages API, the executor's ID goes in the top-level `model` field. The advisor's ID goes in the `model` field of the tool definition. An unsupported combination is rejected with a `400 invalid_request_error` that names the pair, so a local lookup can catch the mistake first.

1. Record the nine advisors that a Claude Opus 5.6 executor accepts. Opus 5.6 is meant for long-running agentic coding and knowledge work.
2. Add Sonnet 5.6 for a Claude Sonnet 5.6 executor, the model that offers the best combination of speed and intelligence. Leave out Opus 4.8, Opus 4.7 and Sonnet 5.5, which it refuses.
3. Add Sonnet 5.6 and Sonnet 5.5 for a Claude Sonnet 5.5 executor. No Opus 4.x model belongs in that set.

```python
OPUS_5_6_ADVISORS = {
    "claude-mythos-5-2", "claude-fable-5-2",
    "claude-mythos-5-1", "claude-fable-5-1",
    "claude-mythos-5", "claude-fable-5",
    "claude-opus-5-6", "claude-opus-5-5", "claude-opus-5",
}

ACCEPTED = {
    "claude-opus-5-6": OPUS_5_6_ADVISORS,
    "claude-sonnet-5-6": OPUS_5_6_ADVISORS | {"claude-sonnet-5-6"},
    "claude-sonnet-5-5": OPUS_5_6_ADVISORS | {"claude-sonnet-5-6", "claude-sonnet-5-5"},
}

def advisor_tool(executor, advisor):
    if advisor not in ACCEPTED[executor]:
        raise ValueError(f"{advisor} cannot advise {executor}")
    return {"type": "advisor_20260301", "name": "advisor", "model": advisor}
```

The table covers three executors only, so extend it for any other executor your application uses. With it, `advisor_tool("claude-sonnet-5-5", "claude-sonnet-5-6")` returns a tool definition. Swapping the two arguments raises an error, because Sonnet 5.5 cannot advise Sonnet 5.6.